Leila is estimating how much load a recipe-planning agent will put on her Redis server, so she needs to know which commands run when a conversation is saved or read back. Her app uses `RedisSessionStore`, the `ioredis`-backed reference adapter for the Claude Agent SDK for TypeScript, which keeps each transcript in a Redis list.

Writing goes through `append()`, which issues an `RPUSH` onto the list plus an index update, both inside a single `MULTI`. Reading goes through `load()`, which is `LRANGE 0 -1` and returns the entire list.

The lists are unbounded, so Leila can add a TTL with `EXPIRE` in a subclass if she needs one. A failed `append()` is logged and surfaced as a stream error message without blocking the conversation, which makes those errors worth monitoring. As reference code, the adapter isn't maintained for production and should be load-tested at her expected throughput.